A news publisher's sync job pushes host rules from a config file. Before each push it compares rules as text, so a rule whose hosts were reordered looks new. The push then fails with status `409`:

```text
another Bundle Domain of the bundle has the same match and action
```

This is `domain_already_exists` from the Claude Tag API, a beta open only to Claude Enterprise organizations and enabled with `anthropic-beta: experimental-claude-tag-2026-10-21`. A domain entry (a "Bundle Domain" in messages) is an allow or block rule in a Bundle. The API refuses a second entry in the same Bundle whose `match` and `action` equal those of an existing entry. The order of the lists inside `match` is ignored, so shuffled hosts still count as a duplicate.

The response puts the existing entry's ID in `error.details.domain_id`. The sync job can read it there, and its comparison should disregard list order.